**Update Bundle Repositories: three overlaps that fail the request**

Update Bundle Repositories (Claude Tag API, beta, Claude Enterprise organizations only) saves nothing if it refuses even one entry. It refuses these overlaps between entries of a Bundle's write access and read-only lists:

1. `owner/*` together with a repository of that same owner in the write access list.
2. A read-only entry naming a repository that the write access list in the same request covers.
3. With only one list sent, an added entry covering a repository that the Bundle holds in the other list.

Because of the third rule, moving a repository between lists requires sending both.